To show a percentage while a chat file uploads in the Zoom Video SDK for Web, an app listens on the main client for `chat-file-upload-progress`, which supplies `fileName`, `progress`, `status` and `fileSize`. A `status` of `'success'` marks a completed upload and `'fail'` a failed one. The upload is started for one recipient, and a cancel function obtained, with `await chatClient.sendFile(file, userId)`.

```javascript
client.on('chat-file-upload-progress', (payload) => {
  const { fileName, progress, status, fileSize } = payload;
  console.log(`Upload ${fileName}: ${progress}%`);
});
```